`context.notify(message, options)` is how a listener script raises a notification in the TypeScript email-agent demo of Anthropic's claude-agent-sdk-demos repository. It calls the notification callback given to `ListenersManager` with this object, and does nothing if no callback was provided:

```typescript
{
  type: "listener_notification",
  listenerId: listenerConfig.id,
  listenerName: listenerConfig.name,
  priority: options?.priority || "normal",
  message,
  timestamp: new Date().toISOString()
}
```

When the options set no priority, the value is `"normal"`. The timestamp is in ISO format.